Evidence from a misbehaving agent may sit in sessions that have already ended, and stopping the agent won't hold that evidence in place. On self-hosted Claude Managed Agents, a session that was terminated, archived, or deleted can lose its `/workspace` volume at any moment. An operator who needs those files should not count on an agent pause, because it gives such volumes no protection.